A cheesemaker's aging-room tracker runs its agent in sandboxes on the creamery's own server. One batch report has frozen. The developer has read every event the application received and finds no error, only a claim that the agent is waiting.

With Claude Managed Agents on a self-hosted sandbox, a `session.status_idle` with `stop_reason.type` `requires_action` and no pending call to answer means the worker failed the work item it claimed. The typical cause is a memory-store mount error, which is logged only on the worker host. The creamery server's logs are therefore the place to look.

After the host is fixed, sending `user.interrupt` to the session re-queues the work. In TypeScript:

```ts
await client.beta.sessions.events.send(session.id, {
  events: [{ type: 'user.interrupt' }],
})
```

The order is to surface the failure, repair the host and then send the interrupt.